**Steadier time to first token away from the Claude API**

Keeping time to first token lower and steadier as an agent's conversation grows does not require calling the Claude API directly or using Claude Platform on AWS. A developer working on Claude Models on Google Cloud (Anthropic managed) or on Microsoft Foundry gets the same capability through the Messages API, with the same supported models and the same beta status. It goes by the name message threads, and a request opts in with the `thread` parameter and a beta header.